A procurement specialist at a dental network keeps a spreadsheet of the software her teams use, with a column for the terms that govern each item. A team has picked up Anthropic's healthcare package from a public code repository, and she needs to fill in that column.

The answer is in the License part of the README for Claude for Healthcare, the plugin in the GitHub repository anthropics/healthcare. It consists of one sentence: "Provided under Anthropic's terms of service." The plugin, installed as `healthcare@healthcare`, bundles skills for payer, provider, pharma and general engineering work with connected MCP servers. For her spreadsheet, the accurate entry is Anthropic's terms of service, and those terms are the document to read for the conditions of use.